Ambitious agent applications carry higher stakes and are harder to supervise, so a team needs groundwork before attempting them. Low-pressure starter deployments supply it: by running agents on work that is not mission-critical, the team learns how they operate, discovers their weak spots and practices integrating them. That reasoning comes from Anthropic, which set it out in its November 2025 article "Building AI agents for startups".